**Returning `tool_result` blocks with the Anthropic Python SDK**

The `tool_result` block returns a tool's output to Claude, and its `tool_use_id` identifies the call being answered. For parallel tool calls, filter `response.content` for `tool_use` blocks, append the assistant turn to the message list, then append one user message with a result for each call. Here `response` is the return value of `client.messages.create`, `MESSAGES` is the conversation list, and `process_tool_call` is your dispatcher, shown with fixed placeholder values.

```python
def process_tool_call(tool_name, tool_input):
    if tool_name == "get_weather":
        return f"The weather in {tool_input['location']} is 72 degrees and sunny."
    elif tool_name == "get_time":
        return f"The time in {tool_input['location']} is 12:32 PM."
    else:
        raise ValueError(f"Unexpected tool name: {tool_name}")

tool_calls = [block for block in response.content if block.type == "tool_use"]
MESSAGES.append({"role": "assistant", "content": response.content})
MESSAGES.append(
    {
        "role": "user",
        "content": [
            {
                "type": "tool_result",
                "tool_use_id": tool_call.id,
                "content": process_tool_call(tool_call.name, tool_call.input),
            }
            for tool_call in tool_calls
        ],
    }
)
```